**`error.details.error_code` in Get Skill errors**

`error.details.error_code` is the location in the response body where the Claude API's Get Skill endpoint (`GET /v1/skills/{skill_id}`) reports a specific error code. The code sits in the `error_code` field, inside `details`, inside `error`. The values listed for Get Skill are `organization_on_hold` and `claude_code_key_creator_not_member`, each paired with HTTP status 400.